`streamResponse(to:)` on a `LanguageModelSession` returns Claude's answer incrementally when the session uses Claude for Foundation Models, the beta Swift package for Apple's Foundation Models framework. Iterate over the stream with `for try await`. Every element is a cumulative snapshot holding the whole response so far; it is not a delta containing only the new text.

```swift
let stream = session.streamResponse(to: "Summarize today's top science stories.")
for try await partial in stream {
  print(partial.content)
}
```